**I've got Anthropic's Engineering plugin and I'm fuzzy on when the standup skill is meant to be used. Also, does it take any arguments?**

The `description` field of the `standup` skill, in Anthropic's `knowledge-work-plugins` repository, lists four situations. You use it when preparing for daily standup, when summarizing yesterday's commits, pull requests and ticket moves, when formatting work into yesterday/today/blockers, or when structuring a few rough notes into an update you can share. On arguments, the front matter of the skill file carries this hint:

```yaml
argument-hint: "[yesterday | today | blockers]"
```

Those three words match the three parts of the update that the skill produces.